**Narrowing compliance review notices by when they were sent**

To set an upper bound on when Anthropic sent a notice, use `created_at[lt]` for strictly before a time or `created_at[lte]` for at or before it. For a lower bound, `created_at[gt]` means strictly after, while `created_at[gte]` means at or after and also lets slightly older notices through. All four take date-time values and none is required. They are query parameters of `GET /v1/compliance/review/notices`, the List Review Notices endpoint in the beta Compliance API of the Claude API.